Twelve tools make up the tool list of the plugin that links Claude to Port's software catalog and context lake. Five are listing tools: `list_blueprints`, `list_entities`, `list_scorecards`, `list_actions` and `list_integrations`. Four are upsert tools: `upsert_blueprint`, `upsert_entity`, `upsert_scorecard` and `upsert_action`. The remaining three are `run_action`, `search_port_knowledge_sources` and `load_skill`. This set belongs to Port IO, a plugin in the Claude marketplace.